**Create, List, Get and Update Environment**

`POST /v1/environments` creates a new environment with the specified configuration, according to the Claude API beta reference. `GET /v1/environments` lists environments with pagination support. `GET /v1/environments/{environment_id}` retrieves a specific environment by ID, and `POST /v1/environments/{environment_id}` updates an existing environment's configuration.

```
POST /v1/environments
GET  /v1/environments
GET  /v1/environments/{environment_id}
POST /v1/environments/{environment_id}
```